`OTEL_EXPORTER_OTLP_ENDPOINT` and `OTEL_EXPORTER_OTLP_TRACES_ENDPOINT` are the two environment variables that switch on OpenTelemetry tracing in the Anthropic CLI (`ant`). Setting either one causes spans, the units that make up a trace, to be exported. With neither set, tracing is off. Native support for OpenTelemetry tracing was added in version 1.41.0, released on 2026-10-14.